Two colleagues at a logistics firm review a draft test question for their shipment-tracking tool server, and each arrives at a different answer that seems defensible. A third draft question turns out to depend on a fact that is not in the system at all.

Both drafts conflict with an answer rule in the MCP Server Evaluation Guide, part of the mcp-builder skill in Anthropic's anthropics/skills repository. An MCP evaluation checks whether an LLM can answer questions using an MCP server's tools, and the guide says answers must be clear and unambiguous. Each question must be designed so that there is a single, clear answer, and that answer can be derived by using the MCP server's tools. The colleagues rewrite the first question until only one value fits, and they rebuild the other around data the tools return.